*From someone setting up a new workspace:* Short version please. How do I get custom Skills auto-checked for security problems on Claude Enterprise?

**Answer:** Enable **Plugin security scanning**. In claude.ai, open **Organization settings**, then **Policy settings**, or go straight to https://claude.ai/admin-settings/plugins/policy.

Once the setting is on, Skills that members upload or edit in claude.ai or Claude Cowork get scanned for signs of malicious behavior. It looks forward only, so Skills your organization already had at that moment aren't included. Skills uploaded through the Claude API (`/v1/skills`, including from the Claude Console) are never part of this scan. Certain data handling configurations, such as CMEK (customer-managed encryption keys), ZDR (zero data retention), or HIPAA readiness, also exclude an organization from scanning.